A law librarian is preparing a lunchtime talk for partners who doubt that tools like Claude will ever be normal in practice. She needs a historical comparison that they will recognize.

Anthropic offers one: it expects legal adoption of AI tools such as Claude to likely follow the path of email and cloud storage, moving from initial caution to a reasonable-care standard to mainstream adoption. Regulators first worried about client confidences passing through third-party servers. ABA Formal Op. 99-413 on email, the state cloud opinions of 2010-12, ABA 477R and the 2012 amendments to Model Rules 1.1 and 1.6 then allowed use with reasonable care in selecting and supervising the vendor. ABA Formal Op. 512 (2024) similarly applies existing duties to generative AI.

The librarian should present this as Anthropic's expectation as of June 2026, not legal advice, in a quickly moving area of law.